**401 or 500: error codes from the sample Zoom bot**

HTTP 401 and HTTP 500 are the two failure codes that the sample Team Chat bot in the Zoom plugin (anthropics/knowledge-work-plugins) returns from its webhook. A 401 signals a signature problem and carries a fixed body, while a 500 covers anything else and passes along `error.message`. The distinction rests on a substring test:

```javascript
if (error.message.includes('signature')) {
  return res.status(401).json({ error: 'Invalid webhook signature' });
}
```

Both errors thrown by `verifyZoomWebhookSignature`, "Missing signature headers" and "Invalid webhook signature", contain that word and so lead to 401. The test belongs to `handleWebhook` in `routes/webhook.js`.